**Retiring a bot from a workspace**

Lucía, a security analyst at a games studio, is reviewing an old reporting bot whose service account still belongs to a Claude API workspace. She needs to inspect its membership and then either change it or remove it.

One path addresses a single service account workspace member, and the HTTP method selects the action:

```
GET    /v1/organizations/workspaces/{workspace_id}/service_accounts/{service_account_id}
POST   /v1/organizations/workspaces/{workspace_id}/service_accounts/{service_account_id}
DELETE /v1/organizations/workspaces/{workspace_id}/service_accounts/{service_account_id}
```

`GET` retrieves the member, `POST` updates it, and `DELETE` deletes it. Lucía supplies the workspace's ID and the bot's service account ID. All three endpoints require an OAuth access token with the `org:admin` scope, and Admin API keys are not accepted. The token comes from `ant auth login --scope org:admin` or from a workload identity federation rule.